**Plain manifests here, no Helm release. After I scale our Claude Enterprise MCP tunnel stack to zero, what takes the place of the uninstall?**

Deleting the resources in that install's manifests from the cluster. Do it once the pods are gone.

An install made with `kubectl apply`, Kustomize included, borrows the Helm removal instructions wherever it has none of its own. In the stop commands, remove `helm uninstall` and the `&&` that precedes it, which leaves the scale and the wait:

```bash
kubectl -n mcp-tunnel scale deployment/mcp-tunnel --replicas=0
kubectl -n mcp-tunnel wait --for=delete pod --timeout=330s \
  -l app.kubernetes.io/instance=mcp-tunnel,app.kubernetes.io/component=gateway
```

These commands assume the name `mcp-tunnel`, so use your install name if it differs. After a timeout, check `kubectl -n mcp-tunnel get pods` for a stuck pod before rerunning.